An engineer who learned EFS from Claude Platform material might look for an organization ID in the bucket path and for case IDs starting with `rvc_`. Neither exists on Claude Models on Google Cloud (Google managed). There, once automated review detects possible misuse, Enterprise Frontier Safeguards (EFS, in beta) places a Safety Case directly under `gs://YOUR_BUCKET/review-cases/`, and the case's ID is a UUID with no `rvc_` prefix.